A plant manager has told staff for years to double-check their numbers, and she has never had a way to tell who did. Looking at the Claude for Manufacturing plugin in Anthropic's `claude-plugins-official` repository, she wonders whether it relies on the same kind of instruction.

Its shared file `computed-figures.md` rejects that approach: "A rule that says 'check your numbers' is a rule nobody can see being skipped. So the check is an output, not an intention." Every run that reports a number must emit a figures block, a code-produced table with one row per figure, giving its value, the data it was computed from and the filter or query used. With the block in hand, she can check three things without re-running anything: the prose quotes the block, ratios come from the same computation as their parts, and subtotals reconcile to their totals.